**Ready-made starting points for project kickoff and task breakdown**

Project kickoff and task breakdown are the two use cases named as examples for a set of template skills and pre-built workflows advertised in the Claude marketplace. Their stated aim is to help users get started quickly on the most common uses of one work management platform. The offer appears in the listing for MeisterTask, whose MCP server connects a user's workspace to an AI assistant.